Moving a property-listing helper to AWS is on a real-estate agency's roadmap. The helper condenses old buyer conversations while keeping the latest exchanges verbatim, and the engineers need to know whether that survives the move to Amazon Bedrock's `bedrock-runtime`.

It does. The technique is keep-tail compaction, which uses the beta `compact-2026-09-04`. It is in beta on six platforms:

- Claude API
- Amazon Bedrock
- Amazon Bedrock (bedrock-runtime)
- Claude Platform on AWS
- Claude Models on Google Cloud (Google managed)
- Microsoft Foundry

The `bedrock-runtime` route has its own condition: the feature is available through the InvokeModel API, and the beta is sent in the request body. Both the compaction request and the follow-up request carry the beta.

Model coverage also varies. Claude Opus 5.6 supports keep-tail compaction on the Claude API and on Amazon Bedrock (bedrock-runtime), but it is not among the models for the Amazon Bedrock Messages API offering.